# Questions about ownership and access in Claude Code Projects

A Claude Code project is a conversation in which Claude coordinates related work by starting a thread for each task. The feature is in public beta on Pro, Max, Ultra, Team and Enterprise plans.

**Can I share my project with a colleague?**
No. A project belongs to one user. You give it its work, and it acts with your own GitHub access and connectors.

**What can a team use together instead?**
On Team and Enterprise plans, Claude Tag puts Claude in your team's Slack channels. Any member of a channel can hand it work, the whole channel sees and steers that work, and it uses the connections an admin set up for that channel.

**I created two overlapping projects. Can I combine them?**
No. Two projects can't be merged into one.

**Can I at least transfer a thread from one to the other?**
No. Each thread belongs to one project. It can't be moved or copied to another project, and it can't be moved out to stand alone.

**Then how does existing work get into a project?**
For a chat or a cloud session, choose **Move to project**. Where a session's menu shows **Continue in project** instead, choose that.

**Where can I open a project?**
With a Claude account, projects are available at claude.ai/code, in the desktop app and in the Claude mobile app.

**Can I use one from my terminal or editor?**
No. The terminal CLI, the VS Code extension and the JetBrains plugin don't offer projects.